Sharing anonymized worker feedback with small business owners "has been game-changing for them," in the words of the Chief Data Officer of Pacific Community Ventures, Sachi Shenoy. The feedback in question comes from worker voice surveys, and the community lender strips names from the responses before owners see them. The remark was quoted in an Anthropic case study on how the lender uses Claude.